**Four mistaken beliefs about Claude's prompt cache**

Prompt caching stores a prompt prefix so that later requests can resume from it. These assumptions about it lead to wrong designs.

**"The API will find my unchanged text wherever I put the marker."** It will not. A breakpoint, the block marked with `cache_control`, is the only place where a cache write occurs. If that block holds a timestamp, per-request context or the incoming message, the prefix hash changes each time and never matches. The lookback, which searches for earlier cache entries, sees only what prior requests wrote at their own breakpoints, and it does not discover stable content sitting behind the current one. Mark the last block that is identical across requests, meaning the end of the static prefix.

**"My whole organization draws on one cache."** That depends on the platform. Amazon Bedrock and Claude Models on Google Cloud (Google managed) isolate caches by organization only. The Claude API, Claude Platform on AWS and Microsoft Foundry add isolation between workspaces, so each workspace builds its own. No cache is ever shared between organizations, identical prompts or not.

**"Every cache write traces back to a marker I placed."** Server tools such as web search are an exception. Their results are cached automatically, so `ephemeral_5m_input_tokens`, the count of tokens written with a 5-minute lifetime, can show writes the application did not ask for.

**"Finding a miss means diffing requests by hand."** Cache diagnostics has the API do the comparison. It examines consecutive requests and reports which part of the prompt diverged, covering many of the manual troubleshooting steps.